**My self-hosted Claude Managed Agents server would install fine without a `release` value, a teammate says. So it's just a label I can skip?**

Your teammate is right about the first install, but skipping it costs you later. When `release` is missing, the `cma-server` Helm chart for self-hosted Claude Managed Agents on Kubernetes refuses every subsequent `helm upgrade`, even one that changes nothing but a setting.

Add the line at the top level of `cma-server-values.yaml`:

```yaml
release: 1.2.3
```

Replace `1.2.3` with the version you used to tag your images. That version appears after the `v` in the name of the release archive, which you request through your Anthropic account team. The sandboxes chart also refuses `helm upgrade` without this line, so copy it into that chart's values file too.